# Test plan: error handling in an EFS list and marking client

**Component.** A client that downloads the Enterprise Frontier Safeguards (EFS) eligibility list from Claude Platform and marks customers as eligible, for a platform that offers EFS.

**Precondition.** The latest version of the client SDK or the `ant` CLI is installed, because the eligibility list and marking samples need it.

| # | Simulated response | Expected message to the operator |
| --- | --- | --- |
| 1 | 404 on the newest list version | Verify that the credential isn't from our internal organization, that we are approved to offer EFS, and that we accepted the EFS terms. Approval and terms are both required. Ask the Anthropic account team if the error remains. |
| 2 | Empty `data` list | Run the checks from case 1, and ask the account team if the list is empty. |
| 3 | 404 while downloading the list's file | Follow Anthropic's procedure for downloading the list with the API. |
| 4 | 400, 429, or 503 on the list request or on a mark | Follow the procedure for downloading the list with the API or for marking each eligible end customer. |
| 5 | 403 on a mark | Ask the account team. |

**Variant: customers apply to Anthropic directly.** Such a platform doesn't receive the list and doesn't mark anyone. Rerun cases 1 and 5 under this setting. Both errors are expected and need no fix, so neither should raise an alarm.

**Fallback text.** When the API can't be used, the operator asks the account team for the list and for every new version. Each arrives as a CSV file with that version's ID. No message should send the operator to the Claude Console for a download, because the Console has none.